**An omitted `version` in `multiagent.coordinator.agents.agent`**

`version` is optional in the `multiagent.coordinator.agents.agent` block, which references an agent that a coordinator may spawn, on the Anthropic Terraform provider's `anthropic_beta_agent` resource. When it is omitted, the entry stays at the version that was latest when the agent was added. Removing `version` from the configuration keeps the current version. An omitted version moves to the latest in two cases: when `id` changes, or when the entry's position in the list changes.

```terraform
agents = [{ agent = { id = anthropic_beta_agent.worker.id } }]
```